**Ambiguous `old_str`: edit the first occurrence?**

*`old_str` is `return None`. It appears at several places in the file. Take the first one?*

No. In the Claude API's text editor tool (`str_replace_based_edit_tool`), a `str_replace` command swaps `old_str` for `new_str`, and the replacement should match exactly one location to avoid unintended edits. When it matches several, your application leaves the file alone and returns an error `tool_result` that gives the count and asks for more context:

```json
{
  "role": "user",
  "content": [
    {
      "type": "tool_result",
      "tool_use_id": "toolu_01A09q90qw90lq917835lq9",
      "content": "Error: Found 3 matches for replacement text. Please provide more context to make a unique match.",
      "is_error": true
    }
  ]
}
```

Set `tool_use_id` to the `id` of the `tool_use` block that requested the replacement, and keep `"is_error": true`.